Long answers from `claude-sonnet-5-6` leave users of a home-brewing advice site looking at an empty box. The C# developer wants text on screen as it arrives, but after calling the streaming method nothing appears in the network log.

The site uses message threads (beta), which keep the conversation on the server so that later turns send only new messages. The SDK helper streams a turn with `thread.stream(...)`. C# names it `thread.SendStreaming(...)`, Go `thread.SendStreaming(ctx, params)`, Java `thread.sendStreaming(...)`, and PHP `$thread->sendStream(...)`.

The quiet log has a C#-specific cause: the request goes out only when the code starts reading the stream, for example with `await foreach`. In every SDK, the loop should then run to the end of the stream, because the helper records the response when the stream reaches `message_stop`. Code that quits sooner has to end the stream so the thread is free for the next turn.